Code for a Model Context Protocol (MCP) server or client has to conform to the protocol, and type safety is offered along with that conformance. A developer writing in Rust, Ruby, PHP, Java, Kotlin, Swift, Go, C#, Python or TypeScript gets both from the official MCP SDK for that language, since protocol compliance with type safety is supported across the whole set of official SDKs.